**`evaluated_permission` of `ask`: how long the pause lasts**

In Claude Managed Agents, a tool-use event with `evaluated_permission` set to `ask` marks a tool call that is paused for confirmation. The pause has no time limit: the call waits indefinitely until the client sends a `user.tool_confirmation` event. Without async tools there is a second effect, because the paused call also blocks new messages to the session.